**Comparing Field Types in `.claude/plugin-name.local.md` Frontmatter**

Strings, booleans, numbers and lists each get their own treatment in the parsing guide that ships with the plugin-settings skill of the plugin-dev toolkit (in Anthropic's claude-plugins-official repository). In every snippet below, `$FRONTMATTER` holds the YAML lines found between the settings file's `---` markers.

**Strings** need a grep for the line and a sed that removes the key. When the value is quoted, appending `| sed 's/^"\(.*\)"$/\1/'` drops the surrounding double quotes.

```bash
VALUE=$(echo "$FRONTMATTER" | grep '^field_name:' | sed 's/field_name: *//')
```

**Booleans** are extracted the same way and remain text, so the test is a string comparison, `[[ "$ENABLED" == "true" ]]`.

```bash
ENABLED=$(echo "$FRONTMATTER" | grep '^enabled:' | sed 's/enabled: *//')
```

**Numbers** add a check. The value must match `[[ "$MAX" =~ ^[0-9]+$ ]]` before it enters a numeric comparison like `[[ $MAX -gt 100 ]]`.

```bash
MAX=$(echo "$FRONTMATTER" | grep '^max_value:' | sed 's/max_value: *//')
```

**Lists** have two methods. Given `list: ["item1", "item2", "item3"]`, grep and sed return the bracketed text, and a substring test such as `[[ "$LIST" == *"item1"* ]]` serves simple checks only. Proper handling converts the list to a JSON array with yq, which has to be installed (`brew install yq`), and walks the items with jq:

```bash
LIST=$(echo "$FRONTMATTER" | yq -o json '.list' 2>/dev/null)

echo "$LIST" | jq -r '.[]' | while read -r item; do
  echo "Processing: $item"
done
```

Of these techniques, full list parsing is the one that replaces grep and sed with other tools.